**Decision guide: subagent, slash command, hook or plan mode in the Claude Agent SDK?**

These four features solve different problems. The examples come from the Claude Cookbook's chief of staff agent, a Python project published September 12, 2025.

**The work needs a specialist.** Choose a subagent. Through the Agent tool, a main agent delegates to another agent that has its own instructions, tools and expertise. This fits when a domain deserves a dedicated expert, when the work should have a conversation history and tools apart from the main agent's, or when several parts of a task can proceed simultaneously.

**Users keep typing the same long request.** Choose a custom slash command, a prompt template triggered by shorthand. It adds no new agent capability, yet its text can direct the agent to a subagent. The example's `/budget-impact` expands to a prompt kept in `.claude/commands`, and that prompt guides the main agent to `financial-analyst`, defined in `.claude/agents`.

**An action must run automatically around a tool call.** Choose a hook, a script that executes deterministically. The example attaches a PostToolUse hook, one that runs after the tool finishes, to Write and Edit. New or modified reports in `chief_of_staff_agent/output_reports/` are then logged to `chief_of_staff_agent/audit/report_history.json`.

**A person should approve the approach first.** Choose plan mode. The agent proposes a plan for the user's approval before taking any action. The example turns it on by passing one argument to its own helper function, `send_query()`:

```python
from chief_of_staff_agent.agent import send_query

result, messages = await send_query(
    "/budget-impact hiring 3 senior engineers.",
    permission_mode="plan",
)
```

The choices combine: that call uses a slash command and plan mode together.